List Connector Request Requesters, in the Claude API's beta Connectors API for Claude Enterprise organizations without HIPAA readiness enabled, can be called with curl as shown below. `$DIRECTORY_CONNECTOR_ID` holds the `mcpd_`-prefixed ID of the connector's directory listing, and `$ANTHROPIC_API_KEY` holds an accepted key, such as an Admin API key with the `read:connectors` scope.

```bash
curl https://api.anthropic.com/v1/organizations/connector_requests/$DIRECTORY_CONNECTOR_ID/requesters \
    -H 'anthropic-version: 2026-10-21' \
    -H 'anthropic-beta: ce-connectors-2026-09-16' \
    -H "Authorization: Bearer $ANTHROPIC_API_KEY"
```